**Q: I'm writing a custom tool for the Claude Agent SDK and want one argument to have a default. Where does the default go?**

It goes in the handler, the async function that runs when Claude calls your tool. An optional parameter in an Agent SDK custom tool has two halves. First, the input schema declares the parameter optional, so Claude is allowed to leave it out of a call. Second, the handler applies the fallback value when the parameter is missing.

The schema half depends on the language. TypeScript uses `.optional()` on the Zod field. Python uses the full JSON Schema form with the parameter left out of `required`. For an `hours` argument that defaults to 12, the handler line is:

```typescript
const hours = args.hours ?? 12;
```

```python
hours = args.get("hours", 12)
```